After a policy rollout, Claude Code refuses to start on a handful of laptops, and the endpoint administrator has been remoting into each one to guess why.

The `managed_settings_resolved` OpenTelemetry event lets him check from his backend. It shows which managed settings sources a machine runs on, whether its policy helper is healthy, and why a machine refused to start. The attributes to query are `managed_settings.trigger`, `managed_settings.sources`, `managed_settings.source_behavior`, `managed_settings.helper.state`, and `error.type`.

Two further attributes come with an extra variable:

```bash
export OTEL_LOG_MANAGED_SETTINGS=1
```

With it set, the Claude Code event adds `managed_settings.settings` and `managed_settings.resolved_sha256`.